**One tool in my MCP App has a huge, deeply nested input schema, and its approval prompt has no Always allow option. What's going on?**

Your schema may be over the size limit. The input schema of an app tool, a tool registered in your view for Claude to call, can be up to 64 KiB as JSON and nested up to 32 levels.

Past that limit, two things happen. Claude receives an empty object schema for the tool in place of the one you wrote, and the user isn't shown **Always allow**, the option that lets Claude run the tool on later calls without asking. Measure the schema's JSON size and nesting depth, then trim or flatten it until it fits both numbers.